**Worked example: a November total that changed**

An analyst pulls November 2026 cost by project from Claude Platform's Usage and Cost Analytics API, using the beta project reports (header `analytics-usage-cost-2026-08-24`). A later pull of the same month shows more cost under one project and less in the rows with no project. Three sessions show how this can happen.

*Session A* was in a project throughout, and its usage was assigned as it occurred. Usage of that kind never leaves its project, so A explains none of the change.

*Session B* ran for a week before a member added it to a classic project, the kind that bundles chats and has a `claude_proj_` ID. The first week's usage had no project when it occurred. Because it predates December 15, 2026 (UTC), a recalculation of November can list it under the project that the session had at that calculation. If it moves, its `cost_code` tag value becomes whatever that project had when the usage took place.

*Session C* is a Cowork session started on claude.ai, which is another case where usage can lack a project. Its project now has a `chan_` ID, the kind that an upgrade of a classic project creates. Since that ID doesn't start with `claude_proj_`, C's unassigned usage sits in the rows with no project.

Recalculation can also shift such pre-cutoff usage into another project or into the no-project rows. Had session B's first week fallen in January 2027, its unassigned usage would have stayed in the rows with no project.